**Do I need the admin role just to call the Safety Cases API?**

*I was hoping one of the other predefined roles would do. We use Claude Models on Google Cloud (Anthropic managed).*

Among the three predefined IAM roles, yes: `roles/claude.admin` is the only one that allows Safety Cases API calls. The other two predefined roles don't allow them.

The URL matters as well. The Safety Cases API, which is in beta, uses the base URL without the workspace on Claude Models on Google Cloud (Anthropic managed). The Activity Feed and the workspace endpoints use that same workspace-free base URL, so a client that calls all three can share one base URL setting.